Once an application has shortened a Claude API conversation with its own summary or cut, the remaining turns hold thinking whose earlier messages have disappeared, and on models with preserved thinking this fails the prefix check. Losing the thinking does not mean losing the turn, since Claude goes on reading a kept turn that has no thinking. Two fixes are available: strip the thinking out of those turns in your code, or send `"drop_block"` with the request.